**Do hand-written assistant turns trigger the prefill rules?**

A developer can author earlier `assistant` turns in a Claude Messages API conversation without touching any prefill rule, as long as another message follows them. The situation changes once such a turn closes the `messages` array. Claude then continues that text, which lets the developer steer the reply's opening, such as forcing a set format or skipping an introduction. Only this last-position message is a prefill, and only unretired Claude 4.5 and earlier models accept it.